Every financial institution has to monitor transactions and perform customer due diligence, yet each goes about it in its own way. Anthropic's customer case study calls this a paradox, and says that under traditional approaches it produced rigid, customer-specific workflows that could hardly be adapted for anyone else. This was the problem facing Parcha, whose in-house workflow engine, two years in development, needed to operate more naturally and flexibly for all of its customers.